**Turning off a tool in conversations already under way**

Chloe administers Claude Desktop for a marketing agency. Whenever she switched off web fetching or shell commands through device management, she messaged everyone to close their open conversations and start new ones so that the change would reach them.

The managed configuration key is `disabledBuiltinTools`, the list of built-in tools that are turned off. In Claude Desktop v2.37337.1 (2026-10-13), a `WebFetch` entry or a bare `Bash` entry added by device management began to also apply to open Cowork and Chat conversations. For those two entries, on that release or later, Chloe can drop the reminder.

The same release raised a configuration warning for a tool name spelled with underscores or hyphens. If Chloe sees that warning, she looks for a spelling like `web_fetch` and writes `WebFetch` instead.